An operations engineer named Hana reviews every container before developers add it to their toolkits. A colleague started a new MCP testing container, saw no browser window appear, and asked whether it was broken. Hana also wants to know which account the process runs under.

Nothing is broken: these are the defaults of the MCP Inspector Docker image, `ghcr.io/modelcontextprotocol/inspector`. It starts in `--web` mode, listens on `0.0.0.0:6274` inside the container, and has browser auto-open switched off. The colleague opens the web UI in a browser after publishing the port on loopback:

```bash
docker run --rm -p 127.0.0.1:6274:6274 ghcr.io/modelcontextprotocol/inspector
```

As for the account, the image runs as the non-root `node` user with uid `1000`. That user cannot modify the installed Inspector package.